**Q: The commerce-builder README talks about "the first ten cases". Do the starter cases stop at ten?**

Ten is the floor, not the full list. `/author-commerce-evals` (commerce-builder plugin, anthropics/commerce-agents) lists twelve case rows per role, authored with you against real catalog or listing ids. Rows 11 and 12 follow once the first ten pass. For a shopping agent, row 11 checks that a constraint stated on turn one still holds, or is superseded, on turn three; row 12 is a plan under a stated budget, where the sum is computed and a miss is said. For a merchant agent, row 11 checks that a target named on turn one is the one staged on turn three, and row 12 is a multi-listing change within the item cap using one round of reads.